An agent behind a chat surface, one steered by a person as it works, and one fielding a continuing stream of requests share a starting pattern in Claude Managed Agents. None of them calls for an outcome, the kickoff in which the harness grades a single deliverable against a rubric, and defining an outcome per answer is not the approach. These jobs start with a conversational kickoff.